**Q: The smaller Claude tier flunked my eval right after the larger tier passed. Doesn't that confirm the larger tier's pass was legit?**

It doesn't. A lower tier failing says nothing about whether the pass above it was real. This matters because a false pass is the expensive error in a model × effort cost walk. A lucky pass makes that cell the incumbent, its cost becomes the pruning bar c*, and the true winner can be pruned as a result. The final confirmation run does catch the mistake, but only after the pruned cells are gone. A false fail is far cheaper, since it only sends the walk one cell right, to higher effort. If the larger tier's margin over your quality floor is inside the noise bar, run it a second time before setting c*.